**Counting Zoom Events operations for tickets and on-demand video**

Five operations cover Tickets, nine cover Video On-Demand, four handle Video On-Demand Registrations and two handle Videos in the Zoom Events API. Calls to any of them are built on the base URL `https://api.zoom.us/v2`. These counts come from the file `skills/rest-api/references/events.md`, an endpoint inventory shipped with the Zoom plugin, a partner-built plugin for Claude that sits in the knowledge-work-plugins repository Anthropic publishes on GitHub.